Mei is a product marketing manager at a logistics firm where an IT administrator decides which add-ons staff can use in Claude. She wants to draft a campaign brief in Claude Cowork today, but the Marketing plugin isn't available to her yet, and she assumes she has to wait.

She doesn't. The Marketing plugin, with its `/campaign-plan` command, is an optional starting point. When an admin manages plugins and it isn't available yet, Mei can skip that step, because a plain prompt works without it.

She gives Claude access to a folder holding her strategy notes, brief template and brand guidelines in the Claude desktop app. Then she asks Claude to turn the notes into a formatted campaign brief (objective, audience, key message, channel plan, timeline and success metrics), build a short kickoff deck from it and keep the voice consistent with the brand guidelines.